Tomás runs a small catering business and wrote a Python script that talks to Claude on Amazon Bedrock. When he asks for a reminder two months before an event, the script fetches today's date and then quits, because it makes one request, runs one function and exits.

A request like his needs a loop. In the Claude Academy course "Claude with Amazon Bedrock", the `run_conversation` function passes the tool schemas, the JSON descriptions of each function's parameters, to its `chat` function. It then keeps looping until the stop reason is not "tool_use".

```python
tools=[
    get_current_datetime_schema,
    add_duration_to_datetime_schema,
    set_reminder_schema
]
```

With that loop, one request can move through `get_current_datetime`, `add_duration_to_datetime` and `set_reminder` in sequence. Tomás wraps his call the same way and ends the loop only when the stop reason is something other than "tool_use".